**Q: How does Box explain handing slide-making to Anthropic rather than treating it as core product work?**

Darryl Sladden, Staff Product Manager for AI at Box, framed it as a question of where each company is strong. In Anthropic's Box case study he said, "Box's strength is in how enterprise content is managed, governed, and put to work." He set that apart from slide generation: "The intelligence to make a good slide is a different problem, and it's one Anthropic has already solved." Box accordingly used Anthropic's Skills API for document generation in the Box Agent, its AI agent, instead of building the capability in-house.